The runbook skill used by Anthropic's analytics agents encodes the process a senior analyst would follow. The agent clarifies the question, finds sources via the knowledge skill (the router to the semantic layer and domain reference files), runs the query, and then loops the result through adversarial review sub-agents. According to the data team's June 3, 2026 article on self-service analytics with Claude, the runbook skill also bundles a dozen reusable analysis patterns, such as retention curves, rate decomposition and funnel analysis, so common requests aren't reinvented each time.